**Is 10 changes per hour an official limit for attestation edits?**

*I saw that figure in the Security posture burst rule and planned to copy it as is.*

It's an example. Both the threshold of 10 and the 1-hour window should be chosen from your own organization's activity. The rule's purpose is to alert when one person makes more attestation changes in a short time than is usual for you. Its sample form, over Claude Compliance API Activity Feed activities stored in your security information and event management (SIEM) system, is:

```sql
type == "org_security_control_attestation_updated"
AND actor.type == "user_actor"
| group by organization_uuid, actor.user_id over a sliding 1 hour of created_at
| where count(distinct id) >= 10
```

Count over every stored activity, and alert only for groups holding an activity stored since the rule's last run.